A developer of a home-lab setup assistant scrubs a leaked API token from a saved chat, sends `"drop_block"` on the next request, and assumes the token is gone. It may still be in her database.

On Claude API models with preserved thinking, such as Claude Sonnet 5.6, any `thinking` or `redacted_thinking` block produced after the token appeared can repeat it. You can neither read nor edit what such a block holds inside. Sending `"drop_block"` falls short because the blocks remain in the history you store.

Find the first place the text showed up and delete every block of both types after it. When the text was in `system` or `tools`, delete all of them. The same step follows removal of personal data or injected instructions. Claude carries on with the conversation, minus the deleted reasoning.